# What the MCP connector leaves to the application

The MCP connector, in beta on the Messages API, removes the need to implement a client for remote Model Context Protocol (MCP) servers. Four duties remain with the developer.

The first is authentication. For a server that requires OAuth, the application finishes the OAuth flow before calling the API and refreshes the token as needed.

The second is trust. Sending `mcp-client-2026-11-21` as the only MCP beta header lets tools deliver images such as charts and screenshots. Claude receives an image before application code has any chance to inspect it, and the image can contain text meant to steer Claude. The choice of trusted servers has to be made before connecting.

The third is careful parsing. An `mcp_tool_result` block has `type`, `tool_use_id`, `is_error` and `content`, and `content` can mix kinds. A `text` block reading "Revenue by quarter" may precede an `image` block whose `source` holds `"type": "base64"`, a `media_type` such as `image/png`, and the encoded `data`. Position is unreliable at both levels. `mcp_tool_listing` blocks, which record a server's tools, can lead the response, and a `text` block replaces any image that the API omits. This Python function, written for a response from `client.beta.messages.create`, checks `type` twice:

```python
def tool_images(response):
    return [
        item
        for block in response.content
        if block.type == "mcp_tool_result"
        for item in block.content
        if item.type == "image"
    ]
```

The fourth is conversation state. To continue after a turn with images, the application returns the assistant message unchanged and keeps `mcp-client-2026-11-21` on the request. Those returned images count toward the new request's image limits.